**Q: Checklist for documenting an MCP tool so Claude uses it properly?**

Write down four things for every tool on your MCP (Model Context Protocol) server:

1. What the tool does.
2. When to use it.
3. What it can't do.
4. Which values each input expects.

Claude never sees a tool's code, so facts that feel obvious to you as the developer are invisible to it unless you state them. For a room-search tool such as `find_available_rooms`, the developer knows that it doesn't check equipment and that the `hour` input uses a 24-hour clock. The first fact falls under item 3 and the second under item 4. A few extra sentences covering them save Claude from guessing.